Odds ratios with 95% confidence intervals, prevalence rates, number-needed-to-treat and least-squares adjusted means (LSMEANS) with standard errors are sample ways to present results for a secondary endpoint. Alongside the chosen format, a protocol describes how assumptions will be checked (proportional hazards, transformations or, when appropriate, nonparametric tests are the examples) and which populations from Section 9.3 the analysis will use. All three requests appear in Section 9.4.3 of the FDA clinical protocol template that the clinical-trial-protocol skill holds in Anthropic's anthropics/healthcare repository.